**Designing a grading rubric for Claude Fable 5.1 evals**

A pass-or-fail score says little about which prompt change to make. Existing Claude Fable 5 prompts should already work well on Claude Fable 5.1, and the known behavioral differences (documented jointly for Claude Fable 5.1 and Claude Mythos 5.1) are addressed one observed symptom at a time. A useful rubric therefore gives graders one question per symptom.

*Written output*
- Is the prose long and dense?
- Does a chat reply have less structure than its content needs?
- Does a summary reuse retrieved wording with no sign that it is a quotation?
- Did a client-side compaction summary lose a constraint, a decision or an exact detail? If so, the model needs to be told what to preserve.

*Agent conduct*
- Were independent tool calls issued one per turn when they could be batched?
- Did the turn stop before the task was finished, or did the model seek permission for work already requested?
- Does the diff hold unrequested fixes, extensions or surplus committed test files?
- Was a file rewritten in full where a targeted edit would do?
- Did the lead agent sit idle while subagents ran, when it could have kept working?
- Did an answer about a chart or dense image miss detail that crop and zoom tools would help with?

The same rubric supports cost decisions. When a task is slower or more expensive than it warrants, effort is the main control, and the rubric shows whether quality survives at `medium` or `low`. At `medium`, Claude Fable 5.1 roughly equals Claude Fable 5 for less money. At `low`, it often rivals Claude Opus and Claude Sonnet models on cost per task with higher scores. Its biggest improvements over Claude Fable 5 show at the higher settings.